**Stored, added and old: the CA terms in a Claude Enterprise MCP tunnel repair**

The repair called "Switch to a CA that setup added" uses several terms for a certificate authority (CA) on an MCP tunnel in Claude Enterprise.

- The *stored CA* is the one an install keeps, in the `mcp-tunnel` Secret on Helm or in `data/` on Docker Compose.
- The *added CA* is a new entry that setup put under **Certificates** on the tunnel's page.
- The *old CA* is the one the install used earlier.
- An *Owner* is an Owner or Primary Owner, who opens the tunnel's page from **Organization settings > Tunnels** in claude.ai.

The diagnosis takes two observations together. The install must have worked before, and an Owner must find that setup added a new CA. When both are true, the CA that the install had stored was lost, and the install moves to the added one.

The operator needs OpenSSL 3. On Helm the work happens in the cluster, and on Docker Compose it happens on the first host.

Evidence accumulates in a fixed sequence. First, `openssl verify` prints `OK`, showing that the CA now stored signed the stored server certificate. Second, the CA fingerprint printed from the install matches the added CA. Third, a tool call test through the tunnel passes. The old CA is revoked only after all three.

Four actions belong to the Owner: spotting the added CA under **Certificates**, comparing it with the printed fingerprint, revoking the old CA, and revoking the install's setup tokens.

A research preview tunnel (its page shows a **Beta** badge or **Beta token**, or has no **Connect tokens** section) can use this repair only on release 3.0.0 or later.